Two property inspectors, Lucia and Ben, open the same service's panel inside a Claude chat on their phones. Lucia's iPhone lets the panel use the camera once she agrees. Ben tries the same thing on his Android phone and gets nowhere, so he suspects he missed a setting.

The panel is the app of an interactive connector, a connector that displays a service's own app in a Claude conversation. Claude limits camera and microphone access for these apps differently on each mobile platform. In Claude for iOS, an app can use the camera and microphone only after the user allows it. In Claude for Android, an app can't use the camera or the microphone at all.

Ben hasn't missed anything, since the limit applies to any interactive connector's app on Android.